**Why an MCP extension cannot claim a stage it was not given**

Moving a file inside a GitHub repository needs only write access, so a directory name alone would be weak proof of a Model Context Protocol (MCP) extension's maturity. To keep the displayed stage tied to an actual SEP, the move must arrive as a pull request carrying a Core Maintainer's approval. That requirement guards both `specification/beta/` and `specification/stable/`, and it is set by SEP-3392, the Extension Lifecycle proposal created on 2026-09-25.